A drone-mapping firm has one Claude Enterprise organization for staff and a Claude Console organization for its product. The developer pointed the same security-reporting script at both, and the Console one returned 404 and an empty change log.

Security posture data in the Compliance API depends on three conditions: the organization is on Claude Enterprise, Security posture is available to it, and its parent organization has the Compliance API enabled. Then the Activity Feed records attestation activities (people's sign-offs on controls) and the results endpoint returns results. A Compliance Access Key with the matching scope is also required: `read:compliance_activities` for the feed, `read:compliance_org_data` for the endpoint, or `read:org_audit` for either.

Organizations on other plans and Claude Console organizations get no Security posture activities and a 404 from the endpoint, so the script should skip the Console organization.